**The identity pin in QuickDesign edit prompts**

The identity pin is a line that the QuickDesign UGC video pipeline, a method for talking-avatar videos in the quickdesign plugin, puts in nano-banana-2 edit prompts: "Same person, same outfit, same setting, same lighting, same props." Alongside it, the prompt states only the change, for example "3/4 side profile from the right" or "looking surprised, eyes wider". Scene tokens that the reference image already shows should not be listed again. The pipeline's reason is that nano-banana-2 re-paints whatever is re-listed and accumulates drift.